**I've used orchestration tools before, so I assume that in Claude Managed Agents I write the plan for a workflow run and the agent just follows my steps. Is that how it works?**

No, the agent is the author. In Claude Managed Agents, each workflow run follows a plan, and the plan is a program that the agent writes. A plan can draw on two kinds of agent. Predefined agents are the saved agents listed in the `predefined_agents` field of the workflows configuration. Inline agents are ones that the plan defines itself, and they are not saved. In the workflows configuration, you choose which saved agents are listed and whether inline agents are allowed, through the `inline_agents` field.